`display_name`, `latest_version_id`, and `source.type` are what Skills API code on the Claude API reads once it stops sending the `skills-2025-10-02` beta header. `display_name` is the Skill's label and replaces `display_title`. `latest_version_id` points to the newest version and replaces `latest_version`. `source` becomes an object, so code inspects its `type` field and no longer compares `source` with a string like `"custom"`. For a custom Skill, the object looks like this:

```json
{"type": "custom"}
```